**Q: I've got my BotFather token. How do I give it to Claude Code, and where does it end up on disk? I usually prefer environment variables.**

Either approach works for the Claude Code Telegram channel, the research preview plugin that lets messages to your bot reach a running session. With the plugin installed, run the configure command in Claude Code with the token from BotFather:

```
/telegram:configure <token>
```

That command saves the token to `~/.claude/channels/telegram/.env`.

If you prefer an environment variable, set `TELEGRAM_BOT_TOKEN` in your shell environment. The timing matters: set it before launching Claude Code. After the token is in place, the next step is to exit and restart with `claude --channels plugin:telegram@claude-plugins-official`.